**Fallback entry: which fields count on a stream**

A fallback entry names a model, plus optional overrides, for the Claude SDKs' client-side refusal fallback middleware (beta) to try after a refusal. Take this entry:

```json
{"model": "claude-sonnet-5-5", "thinking": {"type": "adaptive"}}
```

On a streamed retry, Python, Go, and PHP apply both fields, because they honor everything in an entry. TypeScript, C#, Java, and Ruby read only `model` and `speed` when streaming, so the `thinking` value here doesn't apply in those four languages.